At month end, a finance manager named Adaeze opens a report comparing TRES Finance with DeBank. One staked token shows a purple badge and no verdict on whether the amounts agree, and she wants to understand why.

The tres-asset-balance-validation skill in the TRES Finance plugin for Claude Code pairs DeBank protocol positions with TRES positions using two tests. The first is a protocol name match, case-insensitive and on the first word. The second is token symbol overlap between children, the underlying tokens of a position.

What follows depends on TRES. If TRES data exists for a position token, the skill compares amounts, computes a delta % and assigns match, minor or major status. If no TRES data exists, it assigns `position` status, shown as a purple badge. Adaeze's token falls in the second case, so there was no TRES amount to compare.